**Q: I'm making an inventory of container images for our Claude Enterprise MCP tunnel. I found the proxy and the client in release 3.0.0, but which image does setup use? Did I miss a third one?**

You haven't missed an image. In the Claude Enterprise MCP tunnel stack, the proxy image, `tunnel-gateway`, also runs the setup component. Release 3.0.0 lists two images: `tunnel-gateway` at `v1.0.0`, which serves as both proxy and setup, and `tunnel-client` at `v0.4.9`, the tunnel client. The third component in the release is the Helm chart `tunnel` at `3.0.0`.

For your inventory, the setup component falls under the `tunnel-gateway` entry, which has this digest in 3.0.0:

```text
sha256:c146ff0fe686494319ef97252d598165e0ae04f75ab0be15b1639bb4db176593
```